A configured device that greets its user with the standard claude.ai sign-in screen has not had its Claude Desktop on third-party (3P) configuration read. One common cause lies in a single key, which can be wrong in three ways: it is absent, its name contains a spelling mistake, or it holds a value the app doesn't recognize in the local configuration file or in Windows policy under `HKCU`. The key to inspect for all three is `inferenceProvider`.